**Middleware support in AWS SDK package 0.4.0 (TypeScript)**

Version 0.4.0 of the AWS SDK package, part of Anthropic's TypeScript SDK repository `anthropic-sdk-typescript`, added support for middleware as a client feature. It was released on 2026-06-05, one release after 0.3.0 introduced the AWS client for Claude Platform on AWS. The same 0.4.0 release also marked Claude Opus 4.1 as deprecated.